**Q: Our team uses a few different AI tools. I assumed the skill format was proprietary to Claude Code, so anything we write is locked in. True?**

No. Claude Code skills, which are `SKILL.md` files of instructions, follow the Agent Skills open standard published at https://agentskills.io. That standard works across multiple AI tools.

There is one thing to watch for. Claude Code extends the standard with additional features, such as invocation control, subagent execution and dynamic context injection. As a result, some skill frontmatter fields are part of the standard and others are Claude Code extensions. If you plan to use a skill outside Claude Code, check which group each of your frontmatter fields falls into.